Get file info is the single API that separates Zoom's two classic OAuth scopes labeled "View Chat Message Info". Both cover shared spaces, their members and channels, custom emojis and a channel's pinned history messages, but of the two only `chat:read` includes Get file info. The one without it, as recorded in the Zoom plugin's classic scopes reference in Anthropic's knowledge-work-plugins repository, is the admin variant `chat:read:admin`.